Priya runs engineering operations at a logistics startup. Every new hire needs access to the team's area on Claude Platform, and she wants her onboarding script to handle that step instead of leaving it on a checklist.

The Claude API's Create Workspace Member endpoint fits the job. It adds a user to a Workspace and gives that user a role there; a user added this way is a Workspace Member. The method is POST, and the route is:

```
POST /v1/organizations/workspaces/{workspace_id}/members
```

Priya's script fills in `{workspace_id}` with the ID of the Workspace that the hire is joining, prefixes the route with `https://api.anthropic.com`, and sends a JSON body containing `user_id` and `workspace_role`. A successful request comes back with HTTP 200 and a `WorkspaceMember` object that describes the new membership.